Priya is planning a community garden and wants Claude to dig properly into soil remediation methods for urban lots. Her Pro account recently switched to the new Claude experience, where Claude Cowork and chat are merged into one conversation, and the control she used to start that kind of investigation isn't where she remembers.

The feature she wants is Research, and the merged experience gives her two ways to start it. She can type this command:

```
/deep-research
```

Or she can click the "+" button below the chat input and then choose "Research." These steps apply to accounts that have the new experience, which is offered on Pro, Max, and Ultra plans on web, desktop, and mobile, and on Team and Enterprise plans where Chat and Cowork unified is turned on.